**OAuth sign-in setup and the Tunnel OAuth configuration**

Setting up OAuth sign-in and setting the Tunnel OAuth configuration are two procedures that can take the place of the standard connector steps for a Claude Enterprise MCP tunnel. They come into play when the MCP server's OAuth authorization server sits inside your network, or when its source-IP allowlist blocks Anthropic. Set up OAuth sign-in if the authorization server has no route on the tunnel. Set the Tunnel OAuth configuration if it has a route but no split metadata.